**Finance wants spend per cost center without anyone writing code. And does that figure cover only projects?**

No code is needed. In claude.ai, go to **Organization settings** and open the spend by project or tag page, at `https://claude.ai/admin-settings/usage/projects`. Group by your tag key, the category that you report on, such as `cost_code`, and you'll see Claude Enterprise usage and cost totaled for each value, such as `CC-4410`.

On your second question: the totals there reach beyond projects, because they also include tags on chats and sessions. Remember that if you later build your own reports from your systems and compare them with this page.